**Surely a pending tool approval times out eventually? My Claude Managed Agents agent will run on a schedule and I'd rather not write approval code.**

It doesn't time out. Claude Managed Agents is the hosted agent service where Anthropic runs the agent loop, and each run is a session. When a tool-use event carries `evaluated_permission: ask`, that call is paused until something answers it with a `user.tool_confirmation` event. In a conversational app, the client that streams the session sends the answer. A session started by a scheduled deployment has no client streaming it, so the call waits indefinitely.

Write separate code that lists the session's events and answers each paused call with `user.tool_confirmation`. Make that code deny by default, and approve a call only when the user has given a rule for it.